The MCP connector is the Claude Platform feature for connecting to Model Context Protocol (MCP) servers. It is one of two routes for working with MCP. The other is to build your own MCP client, and the Model Context Protocol guide to building a client, at https://modelcontextprotocol.io/docs/develop/build-client, covers that approach.